**Q: Does BigQuery's `SPLIT` hand back an array? I remember it that way, but I'm not sure what to do with the result.**

You remember correctly. The BigQuery reference in the sql-queries skill (Data Analyst plugin, Anthropic's knowledge-work-plugins repository) notes that `SPLIT` returns an ARRAY, and it shows `ARRAY_TO_STRING` for joining an array into a string:

```sql
SPLIT(str, delimiter)  -- returns ARRAY
ARRAY_TO_STRING(array, delimiter)
```

The skill lists four further array operations, including a membership test that combines `IN` with `UNNEST`. Fields of a struct column are read with dot notation:

```sql
-- Array operations
ARRAY_AGG(column)
UNNEST(array_column)
ARRAY_LENGTH(array_column)
value IN UNNEST(array_column)

-- Struct access
struct_column.field_name
```